A graduate student named Tomás asks an AI to summarize a debate in medieval history. The reply reads like a finished essay: assured in tone, neatly arranged, with citations attached. He is tempted to paste it into his seminar notes as settled, because it looks so complete.

His situation matches the opening of the Claude Academy tutorial "Can you trust what AI tells you?", a 5-minute video. The tutorial describes an AI answer that comes back confident, well-organized and maybe even cited, and then it still asks, "Can you trust it?" In the tutorial's framing, those three qualities leave the question of trust open. Tomás can watch the video before he relies on the summary, since it goes on to show how to choose a level of scrutiny for an AI answer.